A board game publisher turned off cleanup of idle working folders during a database restore and wants it back the same afternoon. That's too soon.

On self-hosted Claude Managed Agents, put workspace retention (`CMA_SANDBOX_WORKSPACE_KEEP` or `dispatcher.retentionDays`) back only after your usual limit has passed since the restore. On some older releases, also wait until you upgrade again. Sessions idle for longer then lose `/workspace`, so first reset the idle time of those that you unpaused.

Set each noted value in the files of the release running at that time. With none noted, remove the setting from `.env` so that the default applies; on Kubernetes, leave the default `0`.

To apply it, run `helm upgrade` for the sandbox chart, or `docker compose up --build -d`, which stops running sandboxes. Compose needs a terminal without `ANTHROPIC_API_KEY`, `ANTHROPIC_AUTH_TOKEN`, `ANTHROPIC_BASE_URL`, or `CMA_SANDBOX_WORKSPACE_KEEP` set, and with `COMPOSE_FILE` exported if used.